Two approaches to grading, model based and code based, are taught in one part of Claude Academy's course "Claude with Google Cloud's Vertex AI." Before reaching them, learners study a typical evaluation workflow, the generation of test datasets and the running of an eval. A 3-minute quiz, the second of nine in the course, comes right after the code based grading lesson. All of this sits in the module named "Prompt evaluation."